# Name, path, scope or map: value types in self-hosted Claude Managed Agents gateway settings

Credentials never go in the YAML settings file of a self-hosted Claude Managed Agents server. With `inference.provider: gateway`, several settings point at a credential instead of holding it, so it helps to sort them by the kind of value that they take.

**A variable name.** Under the `env` supplier (one long-lived key), `inference.credentials.env.var` is the name of the environment variable where the key lives.

**A scope.** Under the `azure` supplier (Microsoft Entra ID tokens), `inference.credentials.azure.scope` is what the server requests tokens for. Take the application ID URI or the application ID of the gateway's app registration and add `/.default`.

**A file path.** The `oauth_exchange` supplier (short-lived tokens) locates its secrets by path, and each auth type makes its own paths mandatory:

| Auth type | Required path |
| --- | --- |
| `mtls` | `inference.credentials.assertion.auth.cert_file` and `inference.credentials.assertion.auth.key_file` |
| `bearer_file` | `inference.credentials.assertion.auth.token_file` |
| `client_secret_basic`, `client_secret_post` | `inference.credentials.exchange.auth.secret_file` |

**A map.** Three maps exist only in the file and have no `CMA_` environment variable:

- `inference.gateway.model_map` is required. It pairs each model ID that agents may name with the gateway's own ID for it. Quote every value.
- `inference.credentials.exchange.headers` adds request headers to the OAuth token exchange. Quote every value here too.
- `inference.credentials.exchange.params` adds at most 16 parameters to that request.

**A plain string.** An exchange needs `inference.credentials.exchange.token_url` and `inference.credentials.exchange.grant_type`, for example `urn:ietf:params:oauth:grant-type:jwt-bearer`. The optional `scope` in that group lists scopes with spaces between them, and `encoding` is `form` unless you choose `multipart`.